Producers at a podcast network see a status label beside each show's claude.ai project after a removal attempt. The developer marked every failure "possibly damaged", which alarmed hosts whose projects were intact.

The status code from the Compliance API's Delete project endpoint (Claude Enterprise only) separates the cases for a project in the new projects experience. When a session blocks the delete, for example the session of a thread connected to the owner's computer, the endpoint returns 409 Conflict and deletes nothing. That project can safely be labeled "unchanged".

A 429, or a 503 that carries no error code, gives no such assurance. Either can come back after some of the project's sessions have been deleted, and those sessions do not return. "Possibly partly deleted" is the accurate label for those two results.